`spinnerTipsEnabled` controls the short tips about Claude Code features that rotate in the spinner line while Claude works, such as "Use plan mode to prepare for a complex request before making changes." The Boolean defaults to `true` and can go in any settings file: user, project, local or managed. `/config` lists it as **Show tips**. A value of `false` hides every tip, and that includes custom tips you added through `spinnerTipsOverride`.

```json
{
  "spinnerTipsEnabled": false
}
```